One piece of logic for deciding whether a declined request was charged can serve a company that reaches Claude through several routes. It works unchanged for Microsoft Foundry, for Claude Models on Google Cloud in both Google managed and Anthropic managed forms, for Claude Platform on AWS, for Amazon Bedrock and Amazon Bedrock (bedrock-runtime), and for the Claude API. On all of these the status is stable and the same rules apply for refusals and fallback pricing.